**Questions and answers: managing Caffeine projects through Claude**

*What is Caffeine, and what does its connector let Claude do?*
Caffeine is an AI app builder with a connector in the Claude marketplace. Its listing calls Claude a "hands-on build partner" and names five activities: creating an app from a prompt, refining it by conversation, following live build sessions, previewing each draft, and managing every project in one place.

*What has to be in place first?*
The user needs a caffeine.ai account, which the connector requires.

*Which tools deal with projects and workspaces?*
There are seven. Two have names that refer to listing: `caffeine_list_projects` and `caffeine_list_workspaces`. Two refer to showing: `caffeine_show_project` and `caffeine_show_project_preview`. The other three are `caffeine_create_project`, `caffeine_delete_project` and `caffeine_go_live`.

*Can a project be deleted through the connector without the user being asked?*
According to Caffeine's listing, it cannot. Deleting a project is one of three kinds of action that always ask first, the other two being creating a project and changing one.

*Does every action stop for confirmation?*
It does not. The listing says that read-only actions run seamlessly, so the asking applies to actions that create, change or delete a project.

*How does a user see an app while it is being built?*
Claude can follow the live build session through the connector and preview each draft. The user can then continue the conversation to refine the app.